**Q: We deleted a Slack channel, recreated it, and now our AWS trust policy no longer matches Claude Tag's tokens. Aren't agent IDs permanent?**

They aren't. Deleting and recreating a channel creates a new agent with a new ID. A channel's agent ID can also change when the channel is shared with another workspace in your Enterprise Grid, or when it stops being shared. Any federated agent access rule pinned to a full subject ending in `/agent/cagt_...` can then stop matching. That applies to gateway mappings, AWS trust policy conditions, Google Cloud IAM bindings, and VPC Service Controls rules. Update the rule whenever the agent ID changes, and check that the new subject starts with your **Subject prefix** before adding it.